**Q: My understanding is that if the morning pulse can't publish the dashboard, I still get the report as a file. Is that true?**

Yes. When the morning-plant-pulse skill in Claude for Manufacturing cannot publish the site's Operations Command Center dashboard, it falls back to saving the page as `pulse-output/operations-<site>-<day>.html`. The full page goes into the reply only when no file can be written at all. The run also states the failure openly, with the line "The dashboard was not updated: [reason]." The reason for the failed publish fills the bracket, so whoever reads the reply knows the dashboard wasn't rebuilt in this run and knows where the current page is.